The facilities manager of a two-building office wants a screen at each reception desk showing who is visiting that site, with the option to open the details of an invitation. Nothing on the screen will change any data.

Zoom's classic OAuth scopes, the named permissions an app requests, include a Visitor Management group. The reference in the Zoom plugin of the anthropics/knowledge-work-plugins repository describes `visitor_management:read` as "View visitor management information" and associates two APIs with it: Get a list of visitors by location, and Invitation details by invitationID. The first supplies the list for each building and the second supplies the detail view for one invitation. Changing things, such as checking a visitor in or updating an invitation, is listed under a different scope, `visitor_management:write`.